An SDK maintainer proposes a shortcut for his Model Context Protocol (MCP) client: when a value copied into an HTTP header gets too long, quietly drop the header and send the body anyway.

SEP-2243, created 2026-02-04 for MCP's Streamable HTTP transport, rejected exactly this kind of rule at specification level, for example "omit headers exceeding 8192 bytes". Servers and intermediaries that route on the missing header would have to parse the body or reject the request, which undermines the purpose of mirrored headers. The threshold would also be arbitrary across deployments, SDK maintainers would have to build and test logic that rarely applies, and HTTP already rejects oversized headers with `413` and `431`.

His shortcut would be non-conforming too: if a client omits a custom header whose value is in the body, the server MUST reject the request. The current MCP specification governs later changes.